**How Agents May Change the Economics of Software Development**

Trend 6 of Anthropic's 2026 Agentic Coding Trends Report links faster development to changes in what companies build and what it costs them. The argument moves from causes, to timelines, to money.

The causes are three multipliers that the report expects to drive acceleration: agent capabilities, orchestration improvements, and better use of human experience. Anthropic predicts that these will compound, because each one enables the others. The expected result is step-function improvement, a jump to a new level, rather than linear gains that build at a steady rate.

Acceleration shows up as timeline compression. The report does not promise this to every company; it is forecast for organizations that intelligently integrate agents into their software development lifecycle. For them, the shorter schedule bears on which projects are viable and on how fast the company can act on a market opportunity. In the report's words, "Development that once took weeks now takes days." A project that was unviable on the longer schedule can become feasible on the shorter one, and the organization can respond to the market more quickly.

The last step is financial. Anthropic predicts that total cost of ownership will decrease, and it ties the decrease to three developments: agents augment engineer capacity, project timelines shorten, and faster time to value improves return on investment.